The launch-your-agent skill (GitHub repository anthropics/launch-your-agent) has a rule for sensitive inputs named during its founder interview. It tells Claude to remind the founder that the Claude Managed Agents sandbox and Anthropic store session data, with no ZDR (zero data retention). Claude also notes that synthesized data is fine for v0, the first version of the agent that the skill scopes and launches.